`{"type": "disabled"}`, sent as the `workflows` member in an `agents.update()`, switches dynamic workflows off for a Claude Managed Agents (beta) agent. For an agent whose stored block is already `multiagent_20261001`, the update looks like this:

```json
{
  "multiagent": {
    "type": "multiagent_20261001",
    "workflows": {"type": "disabled"}
  }
}
```

The feature remains off until a later update turns it on again. Existing sessions aren't changed, since each one copied the setting when it was created.